**Skipping Claude Code's permission prompts in a container or VM**

An isolated environment such as a VM or container, where Claude Code can't do damage, is the only place to use the mode that skips permission prompts. In that mode, even a write to a protected path like `.claude` or `.git` goes ahead without a prompt. Cross-session messaging safeguards stay in force, and the actions that no mode auto-approves are not covered by the skip. The permission mode is named `bypassPermissions`.